An engineering manager named Tomás keeps separate Slack channels for backend work, incident discussion and hiring. He would like an AI helper present in the backend and incident channels, able to reach the team's code, but he does not want it in every conversation.

Claude Tag fits this arrangement. Anthropic announced it in beta on June 23, 2026, for Team and Enterprise customers, and describes it as bringing Claude into Slack as a teammate. The team decides which channels Claude can access, so Tomás can choose the two he has in mind and leave the hiring channel out. The team also connects Claude to its tools, data and codebases, which is how Claude gets the material it works with beyond the messages in those channels.